A museum's volunteer programmer asks Claude for audio-tour scripts. When she prints the reply's content, she gets one dense line that begins with `[TextBlock(text="` and is full of literal `\n` characters. She has been pasting it into an editor and cleaning it by hand to see where a long script ended.

In the Anthropic Python SDK, the message returned by `client.messages.create(...)` holds its output in `content`, a list of content blocks. When the first block is a text block, its `text` attribute contains the generated words as a string:

```python
print(message.content[0].text)
```

Printed this way, the line breaks appear as real paragraphs. The same call shows exactly where a truncated reply cuts out: if the response stopped at the request's `max_tokens` limit, the last printed words mark the break. Printing `message.stop_reason` confirms the cause, since it shows `max_tokens` in that case.